**Doesn't vsql-extension-builder just ship with a fixed copy of the VillageSQL extension API that goes stale when the SDK changes?**

No. The vsql-extension-builder skill, from the VillageSQL Skills plugin in the Claude marketplace, does not rely on hardcoded API references. It dynamically discovers the current VillageSQL Extension Framework (VEF) API by reading the live SDK headers. The listing's stated reason for this design is compatibility across SDK updates: the skill works from the API as the headers currently define it. VillageSQL is MySQL with extensions, and this skill builds those extensions in C++ or Rust.